Two engineers on a mobile team each added automation for questions from the same release-management MCP server in Claude Code. Arjun's script fills in the version form. Lena's script refuses the server's questions on release-freeze days. During a freeze, Arjun finds that his answer never reaches the server, although his script prints it correctly.

Both scripts are Elicitation hooks, which Claude Code runs when an MCP server requests user input mid-task. Their matchers name the same server, so both match the same request. When several Elicitation hooks match one request, a decline from one of them overrides an `accept` or a `cancel` from another. Lena's decline therefore wins, and the server receives `decline`.

For Arjun's answer to go through, Lena's hook must not decline that request. Printing no output and exiting with code 0 does not count as declining.